**Q: I keep seeing SuperMe mentioned as a Claude connector. I assumed it was only useful if you're the one looking for advice. Does it offer anything to people who already have the experience?**

It isn't pitched only at advice seekers. The SuperMe listing in the Claude marketplace describes two audiences. The first is builders who need to think a problem through with people who have done it before. The second is the experienced people themselves. For them, SuperMe says it is "a way to let your work speak for itself, turning what you know into reputation without self-promotion." That is SuperMe's own description of the benefit, so a veteran would be using it to have their knowledge count toward their reputation rather than to ask questions.